Tomás, a freelance DevOps contractor, is setting up access for a small startup. He defines a group in Terraform and wants to add the founder to it without copying the group's identifier by hand.

The example usage for the `anthropic_beta_rbac_group_member` resource in the Anthropic Terraform provider (public beta) shows the pattern. The resource records a User's membership in an RBAC Group. Its `rbac_group_id` argument is set by referencing the `id` of an `anthropic_beta_rbac_group` resource, so the group ID comes from the group definition. Its `user_id` argument is set to a literal string, shown with a sample user ID beginning with `user_`:

```terraform
resource "anthropic_beta_rbac_group_member" "example_beta_rbac_group_member" {
  rbac_group_id = anthropic_beta_rbac_group.example_beta_rbac_group.id
  user_id       = "user_01WxYzAbCdEfGhJkMnPqRsTu"
}
```

Tomás swaps the sample `user_id` for the founder's actual User ID.